A compliance officer at a hedge fund is wary of any tool that might quietly dismiss a flagged trade on her behalf. She wants help getting through the day's flags while keeping every decision herself.

The surveillance-alert workflow in Anthropic's guide "The AI investment firm" splits the work that way. Surveillance systems flag trades and messages that might break a rule. Claude reads each flagged trade or message and rates the likelihood that it is a real problem. It then drafts a recommendation, either to close the item or to escalate it, and sets out why. The officer works from that write-up and makes the call. Since the guide notes that most flags are false alarms, much of the queue consists of items that turn out not to be real problems.